**Q: We have Solve Intelligence connected. What search does ip-legal's fto-triage run, and what record will I get of it?**

With Solve Intelligence connected, the `fto-triage` skill in the ip-legal plugin of Anthropic's claude-for-legal repository tells Claude to run a preliminary patent search across the product's technical description. Claude notes four things: the date of the search, the query used, the jurisdictions covered, and any date window (current in-force patents, recent published applications).

The skill learns what is connected from `## Available integrations` in the practice profile. If a patent-research MCP is available, such as Google Patents Public Datasets or a PatSnap export, Claude uses it. The search is preliminary: a formal freedom-to-operate opinion requires a comprehensive search, full claim construction and element-by-element analysis by registered patent counsel.